A developer building a legal-intake tool has a Claude agent that collects case details over long conversations. She wants her server notified when the agent is waiting for a reply, then to look up that conversation and alert a paralegal. While planning the integration, she needs to know which opt-in value the feature requires.

She is using Claude Managed Agents webhooks, a beta feature on the Claude API and Claude Platform on AWS. Its required beta header is `managed-agents-2026-04-01`. A beta header opens access to features that are not yet part of the standard API.

Webhook events carry only a `type` and an `id`, so her handler fetches the session itself. In the Python SDK, with `event` as the verified webhook event and `notify_user` as her own function:

```python
if event.data.type == "session.status_idled":
    session = client.beta.sessions.retrieve(event.data.id)
    notify_user(session)
```